Recovering from a failed memory store mount on a self-hosted Claude Managed Agents (beta) worker takes two steps. The session is sitting `idle` with a `requires_action` stop reason because the worker failed its work item. Begin by fixing whatever blocked the mount on the host, using the worker log to identify it. Then get the work queued again so that the next claiming worker retries the mount, which you do by sending a `user.interrupt` event.